Finding out what Claude did in a connected tool means checking that tool's own log. Entries from Claude Tag, Claude's presence in Slack, appear there under its service accounts, while anything done through a member's personal connectors shows that member's name instead. To inspect or correct what Claude Tag has remembered, an Owner works with the memory files kept per workspace and per channel, with the ability to view, change, or remove them. For scheduled work, the place to look is the Activity page.